`ok.message().content()` and `failed.error().error()` are the Anthropic Java SDK paths into a Claude Message Batches API result. The first gives a succeeded request's content blocks, where `block.text()` yields text when present. The second gives an errored request's error detail. In this code, `response` is a `MessageBatchIndividualResponse`.

```java
String id = response.customId();
response.result().succeeded().ifPresent(ok ->
    ok.message().content().forEach(block ->
        block.text().ifPresent(text -> System.out.println(id + ": " + text.text()))));
response.result().errored().ifPresent(failed ->
    System.out.println(id + ": " + failed.error().error()));
```